**Start from AWS or from the Verification Portal?**

Wanting zero data retention (ZDR) or Enterprise Frontier Safeguards for an AWS account settles how you link it for Claude user profiles on Amazon Bedrock: the link must begin on the AWS side, and your Anthropic account team can explain the procedure. Accounts that need neither feature take the other route, the Verification Portal. After linking, let the account team know which AWS accounts are now connected to the organization that creates your user profiles.